**Whom `require_loaded_settings` checks**

`require_loaded_settings: true`, the Claude apps gateway setting that rejects most programs other than Claude Code, applies only to developers who match a gateway policy containing Claude Code settings. Developers outside such a policy are not checked. You can add a policy to bring more people under the check, but doing so affects their existing configuration: once the gateway delivers settings, Claude Code by default ignores most keys in an MDM policy or a `managed-settings.json` file. Copy the deny rules, hooks and other settings you need from those sources into the new gateway policy.